In a pull request for a wedding-planning chatbot, a reviewer leaves a comment: "If we drop one of these two client IDs, will we get an error?" The chatbot's maker serves Claude to venues through Amazon Bedrock.

It depends on which ID is dropped. Under Enterprise Frontier Safeguards (EFS), which keeps retained prompts and responses in customer-controlled storage, each end customer has a Bedrock project and a linked user profile that identifies them to Anthropic.

- A missing user profile, or one other than the profile linked to the project, makes the request fail with a 400 error.
- A missing project may raise nothing: the request can be served without EFS and with no error.

So every EFS request names both the project and its linked profile, and is sent to the `bedrock-runtime` endpoint in the project's Region.